**I got a `BadRequestError` from the TypeScript MCP tutorial client, so my MCP server must be misconfigured, right? I've hit a few other errors too.**

Check your account first. In the TypeScript client from the Model Context Protocol (MCP) "Build an MCP client" tutorial, `BadRequestError` calls for ensuring that you have enough credits to access the Anthropic API. Other common messages each have their own check:

- `Tool execution failed`: verify that the environment variables the tool requires are set.
- `No ANTHROPIC_API_KEY found`: check your `.env` file and your environment variables.
- `TypeError`: make sure you are using the correct types for tool arguments.